**Design note: safe writes in a Claude Tag Bundle sync job**

Our job pushes desired Bundle contents through the Claude Tag API (beta, Claude Enterprise organizations only). Some Claude organizations can't add repositories, plugins, credentials, or domain entries to a Bundle through the API, so the job follows four rules.

**Classify each request as the API does.** Replacing a repository or plugin list counts as adding or as remove-only, depending on what the new list does. Adding or updating a credential or domain entry always counts as adding, even when the change narrows or blocks access. Deleting a credential or domain entry isn't stopped by the restrictions, although an organization with a customer-managed encryption key (CMEK) can get a `403`.

**Never implement an update as delete and re-create.** In a restricted organization the delete can succeed while the following add fails, and the removed entry might be impossible to put back.

**Keep a swap in one request.** When a list replacement both adds and removes, a restricted organization has it refused whole, which leaves the list as it was. Splitting the swap into two calls could apply only the removal.

**Bound retries on `503`.** An organization that stores its data outside the US gets `503` each time it tries to add, while its remove-only requests are allowed. Retrying can't succeed there, so the job stops after a few attempts and reports the failure.

The job's error report shouldn't treat one response as the full list of restrictions. The API uses the first description that matches: restricted compliance configuration, then uses CMEK, then CMEK approved or not ruled out, then data outside the US, then cloud sessions not enabled. A later restriction stays hidden behind an earlier one, so the report directs operators to their Anthropic account team.